While tidying up a marathon training planner that runs on Claude Sonnet 4.6, a Java developer hears that fixed token allowances for reasoning are gone on newer models. The planner uses one, and the developer needs to know whether it is already invalid:

```java
.thinking(ThinkingConfigEnabled.builder().budgetTokens(2048).build())
```

On Claude Opus 4.6 and Claude Sonnet 4.6, the Claude API treats this thinking budget as deprecated, not removed. Removal, with a 400 for requests that send it, applies to Fable / Mythos 5/5.1/5.2, Opus 4.7+ and Sonnet 5+.

The mode to use on both 4.6 models is adaptive thinking, where Claude decides when and how much to think. In the Java SDK the change is one line:

```java
.thinking(ThinkingConfigAdaptive.builder().build())
```

Making the swap now also means that a later move to Sonnet 5+ or Opus 4.7+ will not hit the 400 that a budget causes there.